**Negotiated capabilities decide extension support, not the card**

To decide whether a connected MCP server supports an extension, the MCP Inspector web client looks at the capabilities that the server negotiates. Listing an extension on the server's published JSON description, its Server Card, will not make a feature appear, and the card cannot make one disappear either. The card data in question is the `extensionsInfo` entries on its remotes, which Inspector 2.21.0 and later shows with a trust badge in the **Extensions info** list without letting them enable or hide anything.